**Causes of `predecessor_missing`**

`predecessor_missing` is the Claude API's preserved thinking diagnosis for a `thinking` block removed from the middle of the replayed sequence. Four code patterns commonly produce it:

- filters on `type == "thinking"`
- serializers that drop unknown block types or skip empty `thinking` blocks
- a hand-rolled stream parser that loses the `signature_delta`
- strip-and-retry logic that keeps no record of the strip

One related bug fails differently. A serializer that keeps the block but drops its empty `thinking` field gets a 400 instead.